Someone reading Model Context Protocol proposal SEP-1335 should know that part of it, though not all, has been superseded. The proposal that supersedes it is SEP-1699, created on 2025-10-22, which lets servers on the Streamable HTTP transport close server-sent events (SSE) connections at will after sending an event ID. SEP-1699 does not include protocol changes made after it was finalized, and those are documented in the current MCP specification.